After reporting a problem at the warehouse where he worked, Malik was fired. He believes it was retaliation, but he has filed nothing, has no attorney, and cannot tell whether he has a claim worth bringing or where he would begin.

Courtroom5, a plugin in the Claude marketplace that gives civil legal guidance to people who represent themselves, has a tool for this starting point. It is named `case_intake_assessment`. The Courtroom5 listing describes it as a case intake assessment that identifies viable claims and first steps, which are the two things Malik lacks. It is one of three jurisdiction-aware tools in the plugin, which cover serious civil matters across all 50 US states. The listing also names employees fired in retaliation among the people Courtroom5 is built for.